On Monday a librarian building a local-history archive needs one obituary from a newspaper's website. By Friday the project has grown, and she wants every page from a defunct historical society's site before it goes offline.

The Firecrawl plugin for Claude Code has a separate command for each request, and the difference is scope. For Monday's single article she would use:

```
/firecrawl:scrape
```

It extracts a single webpage as clean markdown. For Friday's whole site she would use:

```
/firecrawl:crawl
```

That command crawls and extracts content from an entire website. So when the target is one page, scrape is the match, and when it is everything a site holds, crawl is. Both come after signing in to Firecrawl by running `/mcp` once the plugin is installed.